**The `events.list` polling loop (Claude Managed Agents, Python SDK)**

The `events.list` polling loop sends a message to a Claude Managed Agents session, then checks the newest event every two seconds. It stops on `session.status_terminated`, or on `session.status_idle` when `stop_reason` is set and its type is `end_turn`. Afterward, you walk the events to read the `agent.message` text.

```python
import time

client.beta.sessions.events.send(session_id=..., events=[...])
while True:
    time.sleep(2)
    events = client.beta.sessions.events.list(session.id).data
    last = events[-1] if events else None
    if last and last.type == "session.status_terminated":
        break
    if (
        last
        and last.type == "session.status_idle"
        and last.stop_reason
        and last.stop_reason.type == "end_turn"
    ):
        break
# walk events to print agent.message text
```